**Uniform Intake in the litigation-legal Plugin**

Anthropic's claude-for-legal repository on GitHub includes the litigation-legal plugin, built for in-house counsel who manage many matters at once. Its `matter-intake` skill is how a new litigation matter enters the counsel's portfolio. It is invoked as `/matter-intake`, optionally followed by a matter name, and is meant for use when the user says "new matter" or "intake this matter", or otherwise wants to add a matter.

Whatever the dispute, the skill works through the same ten topics:

1. identification
2. conflicts check
3. source
4. risk triage
5. materiality
6. outside counsel
7. internal owners
8. legal hold
9. key dates
10. initial posture

The skill's stated reason for this sameness is that the portfolio stays comparable. Each matter gets a structured row in a shared log file, `_log.yaml`, and because the rows are uniform, the plugin's status skill can roll them up. A row cannot hold everything, so a narrative file, `matter.md`, captures what the row can't. A third file, `history.md`, is seeded during intake and becomes the matter's event record.

The second topic has a deliberately narrow purpose. The skill states that its conflicts step is not about deciding whether a conflict of interest exists, since that is the judgment of the user or the firm. The step exists to make sure that the check happened and that the record reflects it.